**Zoom plugin: browser table and JS/WASM URL risks for the Probe SDK**

The Zoom plugin's Probe SDK versioning and compatibility reference lists four compatibility risks, two of which are about something other than naming. One is the age of the browser support table compared with current browser versions. The other is mismatches in runtime JS/WASM URL overrides, where JS is JavaScript and WASM is WebAssembly. The Zoom plugin is a partner-built Claude plugin for Zoom integrations in Anthropic's knowledge-work-plugins GitHub repository.